The Google BigQuery - Automations.app plugin, found in the Claude marketplace, does not execute queries automatically. According to its listing, it works from three kinds of material: schemas, redacted exports or authorized metadata. Those inputs are the basis for its help with GoogleSQL reporting, query cost estimates and metadata audits. The listing states the limit on running queries in the words "no automatic query execution."